A newly appointed chief operating officer is asked to write the house rules for AI at her company. Half the leadership fears rules will slow everyone down, the other half fears having none, and she needs an outline.

Anthropic's Enterprise AI Transformation Guide calls an AI governance framework a critical component of any enterprise AI transformation. Its reasoning is that such a framework enables innovation while managing risk, through carefully designed policies that balance protection with productivity. The guide names four critical components. Access controls determine who can use AI systems and what data they can access. Usage guidelines clarify acceptable applications and prohibit problematic ones. Quality standards set review requirements and accuracy thresholds. Compliance protocols ensure that AI use meets regulatory requirements. Those four can serve as her headings.